**What Legacy ZDR commits Anthropic to**

Legacy ZDR (legacy zero data retention) is a Claude API arrangement about storage at rest. Once the API response has been returned, Anthropic does not store the customer's prompts or responses at rest. Two exceptions are part of the arrangement: storage needed to comply with law, and storage needed to combat misuse. The arrangement applies to eligible API features, which the feature eligibility table lists.